A consistent, lightweight interface is the goal for the desktop that Claude operates through computer use. Claude perceives that desktop through screenshots and acts on it with mouse and keyboard actions, so the sandbox needs a screen to render, software to manage windows, and a panel. The environment for the computer use tool (`computer_toolset_20260801` on the Claude API) fills those roles on Linux with Xvfb as the virtual X11 display server, Mutter for window management, and Tint2 for the panel.